The directors of a nonprofit theater meet next week, and the chair has asked counsel for a short account of an investigation into a department head. The directors need to make a governance decision and do not need the full memo.

Counsel can ask for the Leadership/Board summary defined by the internal-investigation skill in the employment-legal plugin of Anthropic's claude-for-legal repository. It covers four things: the allegation and scope in one paragraph, the key findings, the business impact or exposure, and what the company is doing about it. The impact portion stays at a high level, with no specific legal analysis.

The summary opens with the plugin's work-product header. That header comes from the `## Outputs` part of the plugin's configuration and differs by user role, which is recorded under `## Who's using this`. The skill cautions that marking a document does not itself create privilege.